**Hi all, total beginner here. I'd like to make a coding agent on Claude Opus from my terminal using Managed Agents. What do I type, and how do I know it worked?**

Post the definition to `/v1/agents`. This version uses `claude-opus-5-6` and the Managed Agents beta header:

```bash
HEADERS=(
  -H "Content-Type: application/json"
  -H "x-api-key: $ANTHROPIC_API_KEY"
  -H "anthropic-version: 2026-10-21"
  -H "anthropic-beta: managed-agents-2026-04-01"
)

curl -X POST https://api.anthropic.com/v1/agents \
  "${HEADERS[@]}" \
  -d '{
    "name": "Coding Assistant",
    "model": "claude-opus-5-6",
    "tools": [
      {
        "type": "agent_toolset_20260401",
        "default_config": { "permission_policy": { "type": "auto" } },
        "configs": [
          { "name": "web_fetch", "enabled": false },
          { "name": "web_search", "enabled": false }
        ]
      }
    ]
  }'
```

The reply is an object like `{ "id": "agent_abc123", ... }`. Save that `id`, since a session needs it. Under the `auto` policy a tool call can pause for approval: answer `deny` when nobody is watching, and never `allow` every paused call.